**After adding the service account's address to our Claude API federation rule, next to the numeric ID, the token exchange from Cloud Run started returning `401` `authentication_error`. Should I take it back out?**

Keep it and check the token first. With `claims.email` beside `claims.sub`, an Anthropic Workload Identity Federation rule requires the Google identity token to match two values: the readable service account address and the stable numeric ID. A missing `email` claim is the most common Google Cloud-side cause of that failure. Request the token with `format=full` so it carries the claim:

```text
GET http://metadata.google.internal/computeMetadata/v1/instance/service-accounts/default/identity?audience=https://api.anthropic.com&format=full
Metadata-Flavor: Google
```

The `401` message, `Authentication failed`, is opaque, so confirm the deny reason on the authentication history page in the Claude Console.